**Moving the pointer without clicking**

Sometimes the pointer has to reach a position in the browser with no click taking place. The Claude Messages API's browser toolset has a separate action for this, which sends the pointer to a coordinate in the viewport and performs no click. Calls to it appear as a `BrowserMouseMoveToolUseBlock`, whose `input` field has the type `BrowserMouseMoveInput` and whose `toolset_name` is `"browser"`. The action is called `mouse_move`:

```
name: "mouse_move"
```